A full test run or a wide search produces long output, and in Claude Code that output stays in the main conversation for the remainder of the session unless the work happens elsewhere. Other needs point the same way: finishing sooner by doing independent pieces in parallel, getting a review from something with no view of how the code came about, or restricting a task to a smaller tool set than the main session holds, such as read access without editing. The feature that serves all four needs is delegation to subagents.